Fatima administers an agent that reaches her team's issue tracker and wiki through two MCP (Model Context Protocol) servers. She needs a report, grouped by server, showing which tools are turned on.

The Managed Agents agent object gives her that grouping. It is returned by the beta endpoint `POST /v1/agents` on the Claude API, which requires `anthropic-beta: managed-agents-2026-04-01`. In its `tools` array, an MCP toolset has `type: "mcp_toolset"` and an `mcp_server_name` string. Its `configs` array holds per-tool entries with `name`, `enabled` and `permission_policy`, and its `default_config` is the resolved default configuration for all tools from that MCP server.

```python
for tool in agent["tools"]:
    if tool["type"] == "mcp_toolset":
        print(tool["mcp_server_name"], tool["default_config"])
        for config in tool["configs"]:
            print("  ", config["name"], config["enabled"])
```